An organization that has outgrown the Scale tier limits of Claude's Message Batches API starts at the Rate limits page in the Claude Console (`platform.claude.com/spending/rate-limits`), where it can contact sales. Organizations on Claude Platform on AWS or Claude Models on Google Cloud (Anthropic managed) look on the same page for **Request higher limits** and use it when it is shown. Limits above Scale fall under the Custom tier.